The ap-processor skill in Anthropic's Small Business plugin runs a duplicate check before it codes bills. A bill is flagged as a likely duplicate when any one of three conditions holds. The first is the same vendor and the same invoice number, which the skill treats as a definite duplicate. The second is the same vendor and total, invoice dates within 5 days, and no invoice number on one copy. The third is the same vendor and total already staged or paid in the ledger in the last 90 days.